To audit a WordPress site with Claude, a suggested prompt is "Check my site for accessibility and performance issues." For a store, the suggestion is "Help me plan a WooCommerce store for my bakery." A change of look can be requested with "I want my site to feel more modern and clean," and a block with "I need a custom block that displays team member cards." All four examples come from the claude.com marketplace listing for the Build with WordPress plugin.